**Can my Inference hooks server block uploaded files by Purview label without receiving the file itself?**

Yes. Claude Enterprise Inference hooks include file checks, currently in beta, which send your AI security server a file frame (the verdict request describing an upload) for each covered file and wait for allow or deny. Your server can base that verdict entirely on the file's Microsoft Purview sensitivity labels, also called MIP labels.

Turn on **Check files** and leave **Send file content** off, which is its default. In that configuration, the file frame carries none of the file's bytes and none of its text. Add a rule that reads `file.sensitivity_labels.type` in each file frame and decides from the answer. This guarantee covers file frames only, since prompt frames are controlled by a separate switch.